# Code review: an MCP client's elicitation and label helpers

This review covers two TypeScript helpers in a Model Context Protocol (MCP) client written against the 2026-07-28 schema. The first builds the `ElicitResult` that a client returns when a server asks the user for information through `elicitation/create`. The second picks the text to display for a prompt.

```typescript
function toResult(submitted: boolean, data: { [key: string]: any }) {
  return { action: submitted ? "accept" : "decline", content: data };
}

function label(ref: { name: string; title?: string }) {
  return ref.name;
}
```

**Comment 1: an outcome is missing.** `action` is required and has three values, while this code produces two. Use `"accept"` when the user submits the form or confirms, `"decline"` when the user explicitly refuses, and `"cancel"` when the user dismisses the request without choosing. Closing the dialog currently reports a refusal that the user never made.

**Comment 2: `content` is sent too often.** The field is optional and belongs in the result only when `action` is `"accept"` and the mode was `"form"`, as in `{"action": "accept", "content": {"name": "octocat"}}`. Out-of-band mode responses omit it, so accepting in URL mode yields `{"action": "accept"}`.

**Comment 3: the data type is too loose.** Each value in `content` must be a string, a number, a boolean or an array of strings, and the values match the requested schema. Replace `any` with `string | number | boolean | string[]`.

**Comment 4: the label ignores `title`.** In a `PromptReference`, `name` serves programmatic or logical use and `title` is the human-readable label for end users. Return `ref.title ?? ref.name`. Do not reuse the helper unchanged for a `Tool`, where `annotations.title`, if present, takes precedence over `name` when `title` is absent.